A deal team whose virtual data room (VDR) is not on Box will not find a connector for it among the integrations that come with Anthropic's Corporate Counsel Plugin (`corporate-legal`). The route for adding one is the MCP configuration file `.mcp.json`, on the condition that partner URLs are available. The plugin's README names Intralinks and Datasite as connectors that can be added this way and extends the same option to other VDR connectors.